Choosing between the default user interface (UI) and a custom UI, handling the flows that start or join a meeting with host privileges, and knowing which service or controller delegates must be registered first: these three topics are what the Zoom plugin treats as the common question patterns for the Zoom Meeting SDK on macOS. The list appears in the plugin's pointer file "Meeting SDK (macOS) Pointers", found at `partner-built/zoom-plugin/skills/meeting-sdk/references/macos.md` in the GitHub repository `anthropics/knowledge-work-plugins`.